A developer speeding up a game's dialogue generator on the Claude API has been editing the production request code for every experiment. After a dozen trials, the code holds leftovers, and she can't say which settings the current setup really uses.

A measured latency search, which weighs many changes on an eval, keeps experiments apart from the application. During the search, settings stay in the test runner or behind a flag. Only once a result is chosen do its changes get applied.

They go in as uncommitted edits, one change at a time, or as a patch file each where the person deciding is away. They are committed only on that person's word. She moves her model, effort and thinking variants into the test runner, finishes the search, and applies the three winning changes separately.